A developer at a home appliance company built an assistant on the Claude API that answers questions from long product manuals. Her code cuts each manual into pieces, picks a piece for each question and puts it into the prompt. Some answers are completely wrong, and she has spent a week rewording the prompt without looking at the pieces.

Her system is a RAG (Retrieval Augmented Generation) pipeline, and the step to examine is text chunking, the breaking of documents into pieces called chunks. Chunking is one of the most critical steps in such a pipeline, because how documents are split directly affects the quality of the entire system. A poor chunking strategy can insert irrelevant context into the prompt and cause the AI to give completely wrong answers. She should read the chunks that reached the prompt for the failed questions and reconsider how the manuals are divided.